**Effort and data-handling eligibility**

Effort, the Claude Platform feature for trading response thoroughness against token efficiency, is offered on select models, not all of them. It is eligible for zero data retention (ZDR), with the caveat that restrictions apply to Covered Models. The feature is eligible for HIPAA readiness as well. In the Messages API it is set through `output_config.effort`.